**Champion landed at a new company. What gets looked up about that company?**

That depends on whether Common Room already has it. Under the watchlist skill in the partner-built Common Room plugin (anthropics/knowledge-work-plugins), a company that is in Common Room is checked for its owner, segments, customer status and any open opportunity. A company that is not in Common Room is found in Prospector instead: Claude queries `ProspectorCompany` with `groupWebsite` `eq` the domain taken from the champion's `currentCompany` field. That query requests six properties: `description`, `employees`, `revenueRange`, `subIndustry`, `technologies` and `location`. Claude then rates the fit of the move as Strong, Possible or Poor.